A landscaper who chases overdue invoices every Friday asks Claude to build a routine that emails late customers with no check-in at all. He is busy, he trusts the wording, and he says plainly that he does not want to be asked.

Under the build-agent skill in Anthropic's Small Business plugin, Claude does not build that version. The skill creates named, reusable workflows for owners, and it states: "Do not build something that sends or spends without approval gates. Ever, regardless of what the owner asks for." An approval gate is a pause where the owner confirms before the skill acts. Emailing customers is a sending step, so the new skill keeps a gate there even though the landscaper asked to drop it. Steps that are neither consequential nor ambiguous can still run without his sign-off, which keeps the number of pauses low.